**Q: My Claude app is up to about 30 specialized tools, the prompts feel heavy, and my team keeps asking about speed and spend. Am I at the point where some kind of tool lookup makes sense?**

You match two of the conditions in the Claude Cookbook recipe "Tool search with embeddings" (November 24, 2025). It suggests considering tool search when an application has more than 20 specialized tools and context usage becomes a concern. It lists cost and latency optimization being priorities as another reason.

In this pattern, Claude gets a single `tool_search` tool that returns relevant tools on demand, in place of front-loaded definitions. The recipe builds it client-side in Python with semantic embeddings and the beta header `anthropic-beta: advanced-tool-use-2025-11-20`. It also notes that providing all definitions upfront becomes impractical beyond ~100 tools.